**How far trust reaches across subdirectories, branches and worktrees**

After you trust a git repository in Claude Code, you can run `claude` from any of its subdirectories or change branches and the trust still holds. A submodule, or any other git repository nested within, falls outside it. For a worktree of a standard clone, the main checkout's root is the location that counts. The reach across the repository comes from Claude Code keying workspace trust on the git repository root.